**Timeline: the life of a sprint in Canopy**

The stages below follow the build plan for Canopy, a JIRA-like project management application, in Anthropic's archived repository anthropics/riv2025-long-horizon-coding-agent-demo.

**Creation.** A user gives the new sprint a name and a goal. Dates are optional at this point, and name, goal and dates can all be edited afterward.

**Planning.** Issues are dragged into the sprint. Canopy's time tracking lets each issue carry a time estimate, written in forms like "1d", "3h" or "2h 30m".

**Start.** Starting the sprint activates it and sets its start date.

**Work in progress.** Team members log the time they spend, and the remaining estimate is calculated. An epic's total time rolls up from its child issues. Throughout this stage, activity logging tracks all changes to issues under types such as created, updated, commented and status changed. The record is visible in the issue detail's activity tab and in the dashboard's activity feed, and it stays local, with no external logging.

**Completion.** Incomplete issues move to the backlog or to the next sprint. Sprint velocity is auto-calculated at this moment.

**Deletion, the alternative ending.** A sprint that is deleted sends all of its issues to the backlog, with no next-sprint option listed.

**Review and backup.** Sprint reports cover burndown and completion stats, and time reports can be viewed per issue, per sprint or per user. For backup, a project or the entire data set can be exported to JSON. A project can be imported from JSON, a basic CSV import is specified, and a clear-all-data option is included.